**Update a Memory Store with curl (Claude API beta)**

Update a Memory Store, the Claude API's beta endpoint for editing a container of agent memories, is called with curl against `api.anthropic.com`. The API key travels as a bearer token in the `Authorization` header. The example below sends an empty JSON body, and the fields to change (`name`, `description` or `metadata`) go in that body.

```bash
curl https://api.anthropic.com/v1/memory_stores/$MEMORY_STORE_ID \
    -H 'Content-Type: application/json' \
    -H 'anthropic-version: 2026-10-21' \
    -H 'anthropic-beta: agent-memory-2026-07-22' \
    -H "Authorization: Bearer $ANTHROPIC_API_KEY" \
    -d '{}'
```